**Q: Every time I open a Claude Cowork session I retype the same things: my naming conventions, how I like documents laid out, background on my team. Surely there's a better way?**

There is, and it's called standing instructions. They save you from repeating preferences, conventions, or background in each Cowork session, and they come in two scopes.

**Global instructions** cover your whole account and apply to all Cowork sessions. You set them under **Settings > Cowork**. Instructions for a single folder go in a file named `CLAUDE.md`, placed in a folder you've selected in a session, and working in a folder on your computer requires Claude Desktop. Your general layout preferences suit Global instructions, while naming conventions that matter in only one folder belong in that folder's `CLAUDE.md`.